**Preserved thinking: two tests in a fixed order**

Preserved thinking on the Claude API validates each replayed `thinking` block, meaning a block of earlier reasoning that the client sends back in a later request. Validation has two stages. Stage one is the model check, which asks whether the model now reading the block can read blocks from the model that produced it. Stage two is the prefix check, which asks whether the conversation before the block is unchanged. The API reaches the prefix check only after the model check.